**Q: `CLAUDE.md` and our `.github` folder obviously affect how work gets done, so Claude Approvals guards them automatically, doesn't it?**

Don't count on it. Claude Approvals has a built-in list of protected files, the ones that control how pull requests are reviewed: policy files, `.claude/classifiers/`, the root `REVIEW.md`, `.gitmodules`, `.gitattributes`, symlinks, submodule pointers, and `CODEOWNERS` files. You shouldn't rely on anything outside that list being protected.

For other files that matter to you, write a rule in `.claude/approvals.yml`. Likely candidates are the `.github` folder, `CLAUDE.md`, `AGENTS.md`, `.mcp.json`, and the rest of the `.claude` folder. This rule from the starter policy covers every `.claude` folder once the policy is enforced:

```yaml
  - purpose: "A change in a .claude folder takes two people."
    paths: ["**/.claude/**"]
    nested: inherit
    verdict: { claude: comments, seats: 2 }
```